An event dated earlier than the day an organization first turned on Anthropic's Compliance API looks out of place, because recording is not retroactive and earlier activity is never backfilled. The explanation is enrollment in Access Transparency, whose events keep being recorded whether the Compliance API is on or off. Ordinary events, such as sign-ins and chat creation, appear only from first enablement onward. The log with this boundary and this exception is the Activity Feed.